# Signing in to websites during Claude browser tasks

On Team and Enterprise plans, Claude can browse the web through the built-in browser in Claude Desktop or through the Claude in Chrome extension. Two features help when a site asks for a login.

**The secure sign-in form.** In either browser, Claude may ask the user to enter sign-in details in a secure sign-in form. This can happen in scheduled tasks and on single sign-on pages as well. The form's purpose is to keep passwords out of the conversation with Claude, although it doesn't remove every risk. Admins have no dedicated switch for it. The form follows the browser: once an organization turns a browser off, Claude can't request the form for that browser. Tasks started on claude.ai or in the Claude app carry a platform requirement, because the form then needs Claude Desktop on macOS or Windows.

**Found sign-in codes.** Users can have Claude look for a one-time sign-in code in their connected apps, such as email. Claude offers the code, and the user approves it. This feature has an admin setting, **One-time sign-in codes**. A code that Claude finds is recorded differently from a password typed into the form: the code stays in the chat and in any compliance logs.

**Where neither is offered.** Some organizations can't use the secure sign-in form or sign-in codes. That group includes organizations that have enabled HIPAA, zero data retention, or customer-managed encryption keys.